Preparing a Description approach is the step that the Claude Academy course "AI Fluency: Framework Foundations" places before project execution. The learner starts a conversation with Claude and explains the project. The two then discuss three questions: which outputs are needed (Product Description), how Claude should approach each task (Process Description), and what collaborative behavior is wanted (Performance Description). The purpose is to establish clear expectations for the collaboration.